**I've always assumed the version header is mandatory on Claude API calls. Do I need it when I fetch a spend limit, and what value goes in it?**

On the Get Spend Limit endpoint (`GET /v1/organizations/spend_limits/{spend_limit_id}`, in the beta organization API), the `anthropic-version` header is an optional string, so this call does not require it. If you choose to send it, the reference example for this endpoint uses the value `2026-10-21`:

```bash
curl https://api.anthropic.com/v1/organizations/spend_limits/$SPEND_LIMIT_ID \
    -H 'anthropic-version: 2026-10-21' \
    -H "Authorization: Bearer $ANTHROPIC_API_KEY"
```

The second header in that request, `Authorization`, carries your API key as a Bearer token.